**Q: Where does tax-season-organizer document how it gets data out of my accounting software and payment processors? I want to see which systems are covered.**

Look at `reference/connector-queries.md`. In the tax-season-organizer skill of Anthropic's small-business plugin, that file explains how to pull data from each supported ledger: MYOB, NetSuite, QuickBooks, Xero and Zoho Books. It also covers three payment services, namely PayPal, Square and Stripe.

The same file includes the vendor-level fallback. QuickBooks may return only category-level totals with no payee breakdown, and in that case the skill needs the user to export a Transaction List by Vendor. The detection logic, the exact wording for that request and the column mapping per ledger are all kept in `reference/connector-queries.md`.